**Monthly API credits in the Claude Console**

Monthly API credits are offered for Claude Max, Ultra, and Team plans. You view them in the Claude Console, under Settings > Billing in your linked Console organization. All credits appear on that page, each with its amount and its expiry date. Usage is never charged to your Claude plan.